`image_prune_strategy` decides which screenshots stay in the message history of the computer-use-best-practices demo, part of Anthropic's anthropics/claude-quickstarts repository. It takes three values. `"none"` keeps every screenshot. `"simple"` keeps the last N, which the README calls cache-hostile. `"interval"`, the default, keeps the request prefix stable for `image_prune_interval` turns. Stability matters because prompt caching only helps when the prefix is byte-identical between calls. To disable pruning in a `config.toml`:

```toml
image_prune_strategy = "none"
```